**Omitting the answer is not enough**

A figure description can spoil a math question without containing the answer. Calling a pictured coin "a dime" states no value, yet it settles the identity that a question about the coin's worth expects the student to recognize. The test is whether the text names the property being asked about, be it a count, a position, an identity or a comparison. This is the position taken in `references/output.md`, the output guidance for Anthropic's `k12-check-for-understanding` skill in the anthropics/k12-teacher-skills repository.